Analysts at a survey company give Claude large datasets in Claude Desktop on third-party (3P) and run short of room for working files. Their administrator, Tomoko, wants to give each of them 40 GB.

In Claude Desktop 19.9903.0 and later, a setting controls the size of each user's disk for the working files of tasks, from 10 GB (the default) to 100 GB. Its name is `workspaceVmDiskSizeGB`. On a Claude apps gateway, and before Claude Desktop 19.28495.0, Tomoko uses the key's earlier name, `coworkVmDiskSizeGB`.

Any increase must be added to the recommended free disk space, which is 20 GB or more on macOS and Windows and 25 GB or more on Linux (beta). Going from 10 GB to 40 GB adds 30 GB, so she plans for at least 50 GB free on the Windows laptops and 55 GB on the Linux ones.